As owner of a GitHub Enterprise Cloud organization that restricts access by IP address, Viktor switched on the option that lets installed apps through the allow list. He considers the setup for Claude Code cloud sessions and Code Review finished.

One step remains. Cloud sessions in Anthropic-hosted environments and Code Review connect from Anthropic-managed infrastructure, and his organization needs both of these:

1. IP allow list inheritance for installed GitHub Apps, enabled.
2. An allow list entry for Anthropic's outbound IP addresses.

Inheritance alone falls short because it covers only the requests that the Claude GitHub App makes as an installation. The requests that the app makes on behalf of Viktor's users aren't covered by it, so he adds the entry for Anthropic's outbound IP addresses in his organization's allow list too.